A moving company's quoting agent has grown from one tool to two: truck availability and crew availability. The developer copied the old request settings, including `tool_choice={"type": "auto", "disable_parallel_tool_use": True}`, and wonders what a version that handles several lookups per reply should look like.

The multi-tool agentic loop in Anthropic's tool-using agent tutorial passes no `tool_choice` argument to the Claude API. Since `claude-opus-5-6` might return several `tool_use` blocks (tool calls) at once, the Python code collects one `tool_result` for each and sends the list in a single message:

```python
tool_results = []
for block in response.content:
    if block.type == "tool_use":
        tool_results.append({
            "type": "tool_result",
            "tool_use_id": block.id,
            "content": json.dumps(run_tool(block.name, block.input)),
        })

messages.append({"role": "assistant", "content": response.content})
messages.append({"role": "user", "content": tool_results})

response = client.messages.create(
    model="claude-opus-5-6",
    max_tokens=1024,
    tools=tools,
    messages=messages,
)
```

`run_tool` is the developer's function that performs each lookup.